A backend developer reviewing a colleague's design sees that a service will call Claude with no stored key at all. He wants to understand, step by step, how the request gets authorized and what limits it.

The design uses Workload Identity Federation (WIF) on the Claude Platform, which works in two stages. First, a federation rule binds an external identity, such as an AWS IAM role, to a service account, which is the workload's own identity on the Claude Platform. Then, when the workload requests access, the Claude Platform does three things:

1. It verifies the workload's signed OIDC token.
2. It matches the token's claims against the organization's federation rules.
3. It issues a short-lived access token bounded by the service account's roles.

The service account's roles therefore set the limit on the access token that the workload receives.